**Q: Learning Commons connector not hooked up. Can the social studies differentiation still go ahead?**

It can, with a disclaimer. Anthropic's `k12-lesson-differentiation` skill sets out two paths for grounding a social studies lesson in standards, the step its SKILL.md calls "Step 2 — Ground in standards." With the Learning Commons Knowledge Graph connected (a Claude connector that gives access to academic standards across all 50 states), Claude is directed to use the Social Studies section of `references/learning-commons-kg.md`. Without that connection, Claude is told to proceed from best knowledge and add the disclaimer footer to the teacher plan.